# True or false: five statements about Claude Managed Agents

Decide on each statement about Claude Managed Agents (beta) before reading the verdict.

**1. "A webhook handler can reuse the event names from the session stream."**
False. Webhook event types are a separate set and some names differ: the webhook `session.status_idled` corresponds to the stream's `session.status_idle`. Persisted event types follow `{domain}.{action}`, and the stream-only event deltas do not.

**2. "A supported 4-series model ID may end in a date."**
True for two of the six. `claude-opus-4-5-20251101` and `claude-haiku-4-5-20251001` carry dates. The others are `claude-opus-4-8`, `claude-opus-4-7`, `claude-opus-4-6` and `claude-sonnet-4-6`.

**3. "Managed Agents can never be used under zero data retention (ZDR)."**
Almost. It is not ZDR-eligible, apart from self-hosted Managed Agents under Legacy ZDR. Sessions hold state, and a transcript persists until you delete it.

**4. "Seeing `session.thread_status_running` means the session has several agents."**
False. A session with a single agent emits it too, for its primary thread. What multiagent sessions add is that transitions of child threads are also cross-posted to the primary stream.

**5. "`session.error` gives more than a notice that something failed."**
True. The event, sent when an error occurs during processing, includes a typed `error` object, and that object has a `retry_status`. The spelling depends on the SDK language: C# and Go use `Error` and `RetryStatus`, while Java and PHP use `retryStatus`.